**Q: How should I word a prompt so Claude counts objects in a photo correctly?**

Give Claude a methodology instead of a bare question: have it number each object, then verify the total a second way. The Claude Academy course on Claude with Google Cloud's Vertex AI uses this prompt for a photo of marbles:

```
Analyze this image of marbles and determine the exact count using this methodology:
1. Begin by identifying each unique marble one at a time. Assign each a number as you identify it.
2. Verify your result by counting with a different method. Start from the bottom-left corner and work row by row, from left to right.

What is the exact, verified number of marbles in this image?
```

In the course example, this prompt led Claude to the correct count of 12 marbles, whereas the plain question "How many marbles are in this image?" might return 13. Replace "marble" with the object you need counted.